A bookkeeper named Tomás asks Claude for help with a folder of invoices and wonders whether he must first open a different product for file work. His sister, who works at a large company, says she still launches a separate tool for that, and the two of them disagree about who is right.

Both can be right. Claude Cowork, Anthropic's tool for completing tasks across a person's files and tools, is now part of Claude. Tomás only has to ask for what he needs: when a task calls for working with his files, Claude brings in Cowork's capabilities automatically. Anthropic also notes that some organizations still have Claude Cowork separately, which would explain why his sister opens it on its own at her company.